A knitting-pattern assistant asked for a summary of its conversation so far, then answered three more questions while waiting. The summary has arrived, and the developer's draft code replaces the entire history with it, throwing away those three exchanges.

On-demand compaction on the Claude API (beta `compact-2026-09-04`) expects a narrower swap, called adopting the block. On the first request after the `compaction` block arrives, remove from the front exactly the messages that the compaction request carried, and put the block first. In Python:

```python
# summarized: the messages sent on the compaction request
kept = history[len(summarized):]
history = [{"role": "assistant", "content": [block]}] + kept
```

Everything appended since the compaction request remains, including its thinking, and that thinking keeps verifying. Cut no more and no fewer messages than were summarized, and send the `compact-2026-09-04` header on each request that carries the block.